**Can I have Claude write code that calls my tools and also keep those tools strict?**

Those two features don't combine, as of October 2026. Having Claude write code that calls your tools is called programmatic tool calling. Strict tool use is the Messages API feature enabled by `"strict": true` in a tool definition, which makes the input Claude writes for a tool call match that tool's `input_schema`.

Programmatic tool calling can't use strict tools. If you plan for a tool to be called from code that Claude writes, that tool can't be a strict one.